# Chat, Command Channel and Screen Share Compared in the Windows Zoom Video SDK

Three features of the Windows (C++) Zoom Video SDK are set side by side here, as described by the video-sdk skill of the partner-built Zoom plugin in Anthropic's knowledge-work-plugins repository. Each one has a singleton (one instance per feature) fetched from the root `sdk` object, and a callback in the delegate, the app's event-handling class.

| Feature | Singleton type | Getter | Delegate callback |
|---|---|---|---|
| Chat | `IZoomVideoSDKChatHelper` | `sdk->getChatHelper()` | `onChatNewMessageNotify` |
| Command channel | `IZoomVideoSDKCmdChannel` | `sdk->getCmdChannel()` | `onCommandReceived` |
| Screen share | `IZoomVideoSDKShareHelper` | `sdk->getShareHelper()` | `onUserShareStatusChanged` |

Chat and the command channel both pair a send-to-everyone method with a send-to-one-user method. For chat, `sendChatToAll(L"Hello everyone!")` messages everyone and `sendChatToUser(user, L"Private message")` is private. The command channel carries custom data: `sendCommandToAll(L"custom-data")` goes to all, while `sendCommand(user, L"private-data")` goes to a single user. Incoming commands appear in `onCommandReceived(IZoomVideoSDKUser* sender, const zchar_t* cmd)`.

Screen share divides along a different line, between your share and someone else's. The helper handles yours through `startShareScreen(monitorId)` and `stopShare()`. A remote share is subscribed to inside the callback, on the share action object that it receives:

```cpp
void onUserShareStatusChanged(..., IZoomVideoSDKShareAction* shareAction) override {
    shareAction->subscribeWithView(hwnd, aspect);
}
```

The plugin's SDK Architecture Pattern guide credits this sameness with letting developers "Learn once, apply everywhere." It names three further benefits. Singletons remove object lifecycle management, observer-style callbacks keep code decoupled and event-driven, and the tree structure used for navigation makes access predictable.